An Enterprise plan user, or anyone working with a Claude Console API key, needs Claude Code v2.1.283 or later before Claude Code can draft auto mode environment entries for them. The bar is lower on Pro, Max, Ultra, and Team plans, where v2.1.228 is enough, except on native Windows, where those plans require at least v2.1.233. These version floors govern the `/auto-mode-setup` command, which proposes the list of repos, buckets, and domains that the auto mode classifier trusts.